**Q: One of our Claude API federation rules stopped issuing tokens. How can I tell whether somebody disabled it, and who?**

Look at `archived_at` on the beta `BetaFederationRule` object. If that date-time field is set, the rule is archived and rejects token exchange. The field `archived_by_actor_id` identifies the actor that archived it.

Two similar fields cover the rest of the rule's history: `created_by_actor_id` names the actor that created the rule, and `updated_by_actor_id` names the one that last updated it, alongside the `created_at` and `updated_at` timestamps. All three actor fields hold tagged IDs beginning with `user_` or `svac_`, and each of them can be null.